**Q: If `ant` rejects my `--transform` expression on a create command, it checks that before calling the API, so nothing gets made. Correct?**

Not correct. The `ant` CLI applies the `--transform` path (a GJSON expression) to the response body, which exists only after the request has gone to the Claude API. When the path matches nothing in that body, the command exits with code 1 and leaves stdout empty, but a create or change has still taken effect.

```bash
ant beta:agents create \
  --name "My Agent" \
  --model '{id: claude-opus-5-6}' \
  --transform idd
```

Here `idd` is a typo for `id`. The agent is created all the same. Look at stderr before running the command again: both the error and the response body are printed there, so you can see what the API returned.